**What actually controls how far a skill travels in our Claude Enterprise org? I assumed it was one sharing switch.**

It's four separate switches. A skill (a folder of instructions, scripts, and resources that Claude loads when a task calls for it) spreads through these distribution controls:

- **Owner provisioning**: an Owner uploads a skill for every member.
- **Skill sharing**: members share directly with specific colleagues.
- **Share with groups**: members share with an entire group.
- **Publishing**: members submit to the organization library.

The combination you choose forms your customization posture, meaning your organization's rule for who may create, share, and scale customizations such as skills and plugins. Because the controls are separate, check each one on its own.